**OpenSearch domains, API Gateway custom domains, and non-AWS SigV4 APIs in Claude Tag**

In `my-domain.us-east-1.es.amazonaws.com`, an OpenSearch domain endpoint, the region `us-east-1` comes ahead of the service name `es`. Claude Tag can't sign requests to a hostname ordered that way. Two other targets have the same outcome: an API Gateway custom domain, and an API outside AWS that authenticates with Signature Version 4. All three fall beyond what Agent Proxy, the signer behind the **AWS SigV4** credential type for custom connectors, is able to handle.